The `bedrock-mantle` endpoint of Amazon Bedrock serves Claude through the Messages API and streams with server-sent events (SSE). Claude Platform on AWS, which Anthropic operates, uses that request body format and that streaming format as well, so a migrating team keeps both. Four things about its requests do change: the base URL, the service name used for SigV4 signing, the model IDs, and the headers, which gain `anthropic-workspace-id`.